**Q: I've searched GitLab for the Claude app so I can install it the way we did for GitHub, and I can't find it. Am I looking in the wrong place?**

You can stop searching, because GitLab has no Claude app to install for Claude Tag. The GitHub setup works differently, and that pattern doesn't carry over. For GitLab, an admin creates a GitLab user that belongs to Claude, generates a personal access token for that user, and adds the token to Claude Tag as a connector. Claude then calls the GitLab API as that user, so the setup consists of an account and a token.